**We still have a service on Text Completions. Will it survive the SDK upgrade for `2026-10-21`?**

Not if it calls Text Completions through the TypeScript, Go, Java, or Ruby SDK, or through the `ant` CLI. Moving to Claude API version `2026-10-21` takes the legacy Text Completions API out of those four SDKs and the command-line tool, so that code has to be ported as part of the upgrade.

Port it to the Messages API, where a request to `/v1/messages` carries a `model`, `max_tokens`, and a `messages` list. Text Completions is also a dead end on capability: it isn't supported by newer models and features.